Proper span hierarchy, token tracking and PII masking are three things that can be added to an LLM application traced with Langfuse, the open-source LLM engineering platform. In Claude Code, one workflow handles them together, and it also assesses how the project is currently set up. This is the guided instrumentation workflow that comes with the Langfuse plugin for Claude Code.